**I added `load_test_mode` to our Claude apps gateway config and some replicas now won't boot. Shouldn't an older build just ignore it?**

It doesn't. The `load_test_mode` block, which load tests a gateway using canned replies in place of provider calls, requires Claude Code v2.1.282 or later on the gateway server. An earlier gateway that finds the key in `gateway.yaml` refuses to start, so check the version on the replicas that failed.

Order matters in both directions. Going forward, upgrade every replica first and add the block afterward. Going back, delete the block first and roll back afterward. Setting `enabled: false` isn't enough for a rollback below v2.1.282, because the key is still in the file.